**Q: I cloned anthropics/claude-cookbooks and found a folder called `.claude/skills/cookbook-audit`. What is it for?**

That folder holds the cookbook-audit skill, defined in `.claude/skills/cookbook-audit/SKILL.md`. The skill audits an Anthropic Cookbook notebook against a rubric. Its front matter says when it applies:

```yaml
name: cookbook-audit
description: Audit an Anthropic Cookbook notebook based on a rubric. Use whenever a notebook review or audit is requested.
```

So any request to review or audit one of the cookbook notebooks is the intended trigger. An audit has two results: a score worked out from the scoring guidelines, and recommendations on how to improve the cookbook. The guidelines and rubrics that the review applies come from a companion file, `style_guide.md`.